**Q: I always end my Claude API requests with the first few words of the assistant's reply so it carries on from there. After switching to Claude Opus 4.6 I get a 400. Is my request malformed?**

The technique itself is the cause. Supplying a partial assistant message for Claude to continue from is called a prefilled response, or prefill. Beginning with the Claude 4.6 models and Claude Mythos Preview, a prefill on the last assistant turn is unsupported, and the Claude API answers such a request with a 400 error. Claude Opus 4.6 falls in that group. Remove the trailing partial assistant message, and move whatever it accomplished somewhere else, such as a direct instruction in the system prompt or the user message.